**Q: I've never built an app before, so forgive the basic question. If I use Base44 through Claude, do I just explain my idea and get back the whole thing, front end and back end included?**

Yes, that is how the Base44 connector's listing in the claude.com marketplace describes it. You describe what you want to build, and Base44 generates a full-stack project for you, meaning one that covers both the part users see and the part behind it. The listing names three components of that project: data models, backend logic and a working UI (user interface). The division of labor is also stated there: the description is given from Claude, and Base44 is the party that generates the project.